**Who supplies the model list in Claude Desktop on 3P**

Listing the models is the administrator's job in most setups that connect Claude Desktop on 3P (third-party inference) to Claude Models on Google Cloud (Anthropic managed). That holds whether credentials come from in-app Google sign-in, gcloud sign-in, or a distributed credentials file. There is one exception, in which Claude Desktop finds the models on its own: authentication with a helper script.